**Precedence of managed MCP servers, organization plugins, and user additions**

Managed MCP servers rank highest among the extensions in Claude Desktop on third-party (3P). These are the servers that an administrator adds to give users a connector, and they take precedence over the organization's own plugins. Organization plugins come second. Both managed MCP servers and organization plugins take precedence over whatever users add themselves, which puts user additions last in the order.